`model_not_budgetable` is the reason the Claude API returns when it rejects a budget set through Update Session (`POST /v1/sessions/{session_id}`), the beta Managed Agents endpoint, because of model pricing. A `budget` is the session's enforced spend ceiling, and setting one requires that every model the session can run has a public list price.